Anthropic's Early Access Programs were the setting in which Asana integrated Claude into its proprietary Work Graph® data model. According to Anthropic's customer story on Asana, the integration came about through collaboration in those programs. The Work Graph is Asana's model of work-related relationships, context and information across an organization, and Claude was brought together with it for Asana AI.